# Claude Duet: Questions and Answers

**What model is behind Claude Duet?**
Claude Duet, the proactive agent that Anthropic offers as a research preview, is powered by Opus 5.5.

**Where does it run its tasks?**
It has its own computer in the cloud and works there with the apps that the user connects. A message arrives from Claude Duet once the work is done or once a decision is needed from the user.

**Does an always-on agent interrupt constantly?**
Anthropic says that while Claude Duet is always on, it uses good judgment when it reaches out and knows what can wait.

**Does it start from nothing?**
No. Claude Duet uses the person's Claude account, including memory, skills and connectors. The memory, skills and apps from the Claude app are there from the first message.

**Where are logins and approvals handled?**
Anthropic states that approvals, logins and safety checks all run in the user's own cloud computer, and it gives this as the reason that sensitive details stay private.

**What everyday work can it do?**
Claude Duet can send a morning brief and flag whatever needs the user in their inbox and calendar. It can draft replies, which the user then approves. It can also assemble a brief, a deck or a dashboard.